`listen.trusted_proxies` lets the Claude apps gateway see past a load balancer to each client's address. Without it, every developer appears to come from the load balancer's IP and shares one per-address sign-in limit, which a rollout to thousands of developers can reach on the first morning. If the load balancer belongs in this list, meaning it appends client addresses to `X-Forwarded-For`, add it before changing anything else. When developers still share addresses afterward, for example a few NAT or VPN egress addresses, raise `rate_limits`.